**Why the approval page sometimes offers no organization**

To link a customer in Claude Platform OAuth linked billing (beta), an app sends a person to an approval page, where they select the Claude organization to connect to one of the app's user profiles. Who the person is, and which profile the app sent, decide what that page can offer.

Role comes first. Approving takes the Admin or Billing role in the organization. Someone holding neither role anywhere has nothing to select, and when they click the button that returns to the app, the redirect URI receives `error=access_denied` with the app's `state` value.

Three further situations end the same way. A live app can't be linked by someone whose sole organization is the one that owns it. Some kinds of organization can't link, so a person who has only those is offered none. Finally, the profile that the app sent may already be linked to an organization this person can't approve for.

That last situation can return `user_profile_already_linked` instead. When its `error_description` starts `This user profile already has an active connection`, the profile is tied to another organization, and the person might be signed in to an account that can't approve for it. Unlinking would stop billing the profile's customer, so the developer asks before acting. If the customer stays, the connection is kept, and an Admin or Billing member of the linked organization gives any needed approval with the same profile. If the customer prefers to switch, the developer moves them to another organization.

A different case arises when the person does select an organization and `access_denied` comes back with `the request cannot be approved for this organization`. The selected organization can't approve the app, and the person should be asked to pick another.